**Q: Our platform team and a couple of app teams all work in one AWS account. If I drop the Enterprise Frontier Safeguards bucket in there, who could get at the contents?**

Two groups in that account could: anyone able to create IAM roles, and anyone holding wide Amazon S3 and AWS KMS permissions. In customer-owned storage for Enterprise Frontier Safeguards (EFS, currently beta), where a workspace's Sealed Safety Data lives in your own S3 bucket, those people can read your Transcripts and Safety Case files. They can also delete files and cut off Anthropic's access to the bucket.

Check who has those permissions before you choose a shared account. Anthropic's recommendation is a dedicated account that holds only this bucket and that no other Anthropic organization has used for customer-owned storage.